**When an MDM profile fits**

The MDM profile is the delivery model in which the full configuration of Claude Desktop on third-party (3P), the standard app in third-party inference mode, is deployed to devices as a profile. It fits when one configuration, or a few group-scoped profiles, covers the fleet. If the profile points at the organization's own cloud provider or gateway, users need no sign-in to Anthropic.